Offboarding checklists need a tunnel step in organizations that use Claude Enterprise MCP tunnels to reach private Model Context Protocol (MCP) servers, because a departure does not invalidate a token that the leaver created or deployed. Ask which tokens the person handled. For the token that the tunnel client uses, the connect token, put a replacement in place. For the setup token, have a member with the Owner or Primary Owner role revoke it, then check the tunnel's certificate authorities (CAs).